**Q: Once I hook Scribe MCP up, Claude can see everything in our company's Scribe account, right? Other teams' workflows too?**

No. Scribe MCP, the Claude marketplace listing that connects Claude to Scribe, authenticates with OAuth and respects the permissions that you already have in Scribe. In the listing's words, "Claude only sees the teams, documents, and workflows visible to you." If another team's workflow is hidden from your Scribe account, it stays out of Claude's view when Claude works through your connection. If you can see that workflow in Scribe, it falls within what Claude may see. The boundary follows the existing Scribe permissions of the user who connects, and it covers all three categories named: teams, documents and workflows.